A text-only chat feature written in TypeScript may later need to accept a picture along with the user's question. The Claude API call stays the same regular `client.messages.create`; what changes is the shape of the user message. Its plain string gives way to a list of blocks, the image leading and the text following. That list is the array form of `content`.

```typescript
// text only
{ role: "user", content: "What is the capital of France?" }

// image plus question
{
  role: "user",
  content: [
    { type: "image", source: { type: "url", url: "https://example.com/image.png" } },
    { type: "text", text: "Describe this image" },
  ],
}
```